Confirmation that a User has joined an RBAC Group arrives from the Claude API as status 200 with a small JSON body. In this example, the User whose email is `user@example.com` was added to the group `rbac_group_012rppKaSVsmTo6NqRDXQXNF`:

```json
{
  "created_at": "2024-10-30T23:58:27.427722Z",
  "email": "user@example.com",
  "rbac_group_id": "rbac_group_012rppKaSVsmTo6NqRDXQXNF",
  "type": "rbac_group_member",
  "user_id": "user_01WxYzAbCdEfGhJkMnPqRsTu"
}
```

A body of this shape is the success response of Add RBAC Group Member, part of the RBAC Groups API that only Claude Enterprise organizations can use.